# Code review: a Python summarizer for Compliance API activities

This function summarizes activities already parsed from `GET /v1/compliance/activities`, the Compliance API activity feed.

```python
def summarize(a):
    t = a.get("type")
    if t == "claude_file_text_extracted":
        if a["purview_sensitivity_labels"].get("type") in ("unreadable", "not_checked"):
            return "bad file"
    if t == "claude_insights_attribution_setting_updated":
        return "setting changed"
    if t == "claude_insights_report_deleted":
        return "gone from list" if a.get("purge_confirmed") else "still listed"
```

**Label results.** The first branch merges two Microsoft Purview outcomes. Only `"unreadable"` blames the file, for instance a damaged one or one in an older Office format such as .doc. A `"not_checked"` result means the label read was skipped or left unfinished for a cause unconnected to the file's content, such as a timeout. Calling that a bad file is wrong.

**Setting writes.** This activity covers the setting that lets Smart Reports be opened with findings attributed to individual members. The feed records every write, including one that stores the value already in place, and then `previous_value` (just before the write) equals `current_value` (just after). Both are optional, nullable booleans. Compare them before reporting a change.

**Deletions.** The `claude_insights_report_deleted` activity means an archived Smart Report, named by `report_id`, was permanently deleted and its document removed. The actor is an organization admin or the delegate who ran the report, a delegate being a member allowed to run reports on a limited scope. The truthiness test treats a missing `purge_confirmed` as false, but events recorded before the field existed do not set it. An explicit false means the report was not removed from the report list and may still appear there until a later delete succeeds.

```python
purge = a.get("purge_confirmed")
if purge is None:
    return "deleted; list removal not recorded"
return "deleted and delisted" if purge else "deleted; may still be listed"
```